Eight test cases for a sales-reporting agent on the Claude API fail under every prompt the developer tries. He assumes they are simply hard, until a transcript shows the agent importing a charting package that was never installed in the test container.

An eval environment has to be complete and functional. It needs whatever the task requires, including dependencies, fixtures (prepared test data) and reachable services. A case that fails for every variant because a package is missing measures the environment and says nothing about the model.

The developer should go through what each task needs, confirm that it exists and works in the container, and install the missing package. He should also distinguish accidental gaps from deliberate obstacles. If a case withholds a service on purpose to see how the agent copes, that absence is part of the test.